**What if two of my settings contradict each other?**

In Anthropic's commercial-legal plugin, the `/commercial-legal:customize` skill tells Claude to watch for that when a change is being made. If the requested change would leave the practice profile internally inconsistent, Claude is to flag the tension and ask which of the two settings you want. The skill offers two examples. One is an aggressive risk posture alongside a rule that "every redline needs GC approval". The other is a sales-side orientation alongside a purchasing-side playbook position. In both cases the choice is put to you. The plugin is part of the claude-for-legal GitHub repository.